A library help desk bot has an odd bug. Its interface keeps the reply area hidden until some reasoning has shown up, and for one question about opening hours the reply never appeared. The developer had requested `thinking={"type": "adaptive", "display": "summarized"}` from the Claude API and expected every stream to open with a reasoning summary.

With adaptive thinking, the thinking block is optional. Claude can skip thinking, and the stream then starts with text. Code that consumes the stream must not assume a thinking block is present.

The fix is to react to whichever block actually starts. In this Python SDK loop, `stream` comes from `client.messages.stream`:

```python
for event in stream:
    if event.type == "content_block_start":
        match event.content_block.type:
            case "thinking":
                print("\nReasoning summary:")
            case "text":
                print("\nAnswer:")
```

A response without thinking now prints only the answer heading, and the bot displays its `text_delta` content right away.